A finance professional can build and refine a model in Excel, turn it into a deck in PowerPoint, write the memo in Word, and send a morning brief in Outlook, with Claude present in each app. Reading formulas, updating models, and editing slides all happen without switching to another tool. The Anthropic product that runs inside these four apps is Claude for Microsoft 365.